**When I open the claude-api skill's full eval viewer, how does each attachment kind appear? Mostly curious whether model-written HTML gets dropped straight into the report page.**

It doesn't. An `html` attachment displays inside a sandboxed, scrollable iframe. The other previewable kinds work like this:

- `image` and `svg` display inline.
- `pdf` uses the browser's native viewer.
- `json` and `text` display in a `<pre>` block.

Each one comes with a Hide/Show toggle. Anything outside these kinds shows up as a download chip. This rendering belongs to the full viewer built by `build-report.mjs`. The lite report previews nothing and links the trace file, from which you open the referenced paths yourself.